`helm`, `kubectl`, `docker buildx`, `openssl` and the `ant` CLI are the local tools for installing self-hosted Claude Managed Agents on Kubernetes, and you run every command from the top directory of the extracted release archive. The install also calls for PostgreSQL 16 or later that the cluster can reach, a registry it can pull from, and a Claude API key for the server's model calls, though another inference provider is possible. Cluster-admin rights or the equivalent are required, because namespaces, Roles and a ClusterRoleBinding are created.